Priya, an IT administrator, keeps a spreadsheet that pairs each security check on her Claude organization with the setting she would have to change. She has been matching them by hand from their English labels, and she doesn't trust the result.

The Compliance API's security posture endpoint, `GET /v1/compliance/organizations/{organization_id}/security_posture`, gives her that link directly. Each entry in its `controls` list is one security control, and each control has a `setting_name` field. That field holds the `name` of the entry in the organization's effective settings that the control reads. For the single sign-on control, for example, it is `"sso_enabled"`.

Her spreadsheet has to allow for blanks. `setting_name` is null when the control reads no such entry, so those rows have no setting to join to.

```json
{
  "id": "sso_enabled",
  "display_name": "Single sign-on (SSO)",
  "setting_name": "sso_enabled"
}
```